Imagine one Claude API call that should report its first failure rather than be resent, in a Python program whose other calls keep the default of 2 retries. The Anthropic Python SDK lets the retry count be chosen in two places: on the client, or per call through `with_options()`. A value of 0 switches retries off. The parameter in both places is `max_retries`:

```python
client.with_options(max_retries=0).messages.create(
    model="claude-opus-5-6",
    max_tokens=1024,
    messages=[{"role": "user", "content": "How do I read a JSON file?"}],
)
```